**Asking Cowork for a counted, quoted themes brief**

Getting a single page of customer themes for product and marketing, each with a count, a quote and account names, takes one request in Claude Cowork. After selecting the transcript folder, such as `Calls / 2026-Q1`, paste in this suggested prompt:

```
Read every transcript in this folder and cluster what customers are saying into themes. For each theme give me the count, the best one-line quote, and which accounts said it. Write the one-page themes brief to the folder for product and marketing.
```